**Does a question fit ASOSpy? A short decision guide**

Someone deciding whether the ASOSpy plugin from the Claude marketplace suits a task can check the question against what its listing says it covers. The checks below follow that listing.

*Is the question about the App Store or Google Play?* ASOSpy supplies market intelligence for those two stores. A question about an app on either one falls within the stated scope.

*Does it need one of the listed data types?* According to the listing, the plugin lets Claude do the following:

- locate apps
- read install and revenue estimates
- read top charts, meaning store rankings
- work with keyword research
- read user reviews
- read ad data

A product manager who wants to know how a rival's app is ranking, what reviewers say about it and roughly how much it earns is asking for three of these at once: charts, reviews and a revenue estimate. A marketer comparing search terms and advertising for a category is asking for keyword research and ad data.

*Will an estimate do?* The listing speaks of estimates, so answers about revenue come back as estimated values.

*How does Claude get the data?* The data arrives through the ASOSpy MCP server, an MCP (Model Context Protocol) server being a service that Claude connects to in order to use outside tools and data. The plugin also brings six research skills, which are packaged instructions for Claude's research tasks.